**Running the Hello World Zoom App locally**

The zoom-apps-sdk quick start in the Zoom plugin (anthropics/knowledge-work-plugins repository) builds a Hello World Zoom App with an Express backend. It runs the app on a local machine in five ordered steps: install dependencies, start an ngrok tunnel to port 3000, copy the https URL that ngrok provides, update `.env` with that URL, and start the server.

```bash
# 1. Install dependencies
npm install

# 2. Start ngrok tunnel
ngrok http 3000

# 3. Copy the https URL (e.g., https://abc123.ngrok.io)

# 4. Update .env with ngrok URL
# ZOOM_APP_REDIRECT_URI=https://abc123.ngrok.io/auth

# 5. Start server
npm run dev
```